**Our cluster already runs spire-controller-manager and we like keeping everything as Kubernetes resources. Can the entry for our Claude API service be one too?**

Yes. On a Kubernetes cluster running spire-controller-manager, you can declare SPIRE registration entries with the `ClusterSPIFFEID` custom resource, which takes the place of calling `spire-server entry create` directly.

A registration entry maps a workload's runtime selectors to a SPIFFE ID, its identity URI. Each workload that calls the Claude API through SPIRE-based Workload Identity Federation needs one, however you create it. Once the entry exists, use the workload's SPIFFE ID in the `subject_prefix` of your Anthropic federation rule. The `ClusterSPIFFEID` route depends on spire-controller-manager running in the cluster.